**I assumed Cowork's cloud connectors were all read-only. Is that wrong?**

Yes, it depends on the connector. In Claude Cowork, some cloud connectors only let Claude read and search, while others can also act on files. The Google Drive connector can create, share, move, and trash files. The M365 (Microsoft 365) connector can create and update files, but only when its write tools are turned on for your account. Since abilities differ, don't assume one connector behaves like another. To confirm what a given connector can do, read its description at the moment you enable it.